**Upload records with no Purview answer**

Some Claude project upload records in the Compliance API activity feed (`GET /v1/compliance/activities`) say nothing about Microsoft Purview sensitivity labels. This means only that no answer was recorded for that upload. A document saved from text alone, with no file, can produce such a record, and so can an upload in an organization for which Anthropic had not yet enabled the field. Concluding from the gap that the field was switched off would be unsound. The empty or null field in these cases is `purview_sensitivity_labels` on `claude_project_document_uploaded`.